**Q: Our gateway's log shows it rejecting part of what the self-hosted Claude Managed Agents server sends, and all turns are failing. The address and credential are definitely correct. Should I be editing my agents so they send less?**

The change belongs on the gateway. Self-hosted Claude Managed Agents has a set of model gateway requirements for the service that carries your server's model calls. When the gateway's log shows that it refuses part of the request, change the gateway so that it meets those requirements.

One kind of refusal has a fallback on the server side. If the gateway refuses streamed calls and you can't make it accept them, you can turn streaming off with the `gateway` provider's `inference.gateway.streaming` setting.